**When our classifier times out or errors, I want a specific verdict instead of the default. I added an override for `= error`, but the check still fails. What am I missing?**

Check two things in your Claude Approvals policy file, `.claude/approvals.yml`.

First, order: an override on `= error` or `= incomplete` has to sit above the overrides that read the classifier's answer.

Second, location: an override can't choose another verdict for an answer that's missing in the rule's own `if`. In that case the check fails with **A classifier had no result**. Move the comparison that reads the classifier, such as `"repo/change_risk = low"`, out of the rule's `if` and into an override. A run stopped at its time limit reads `incomplete`, so cover that value too. Claude Approvals is in public beta on Team and Enterprise plans.